**Q: I assumed PR Steward jumps on every Dependabot PR the moment it opens, as it does for my teammates' PRs. It doesn't seem to. Why?**

The trigger is different for bots. On a pull request from a listed bot, meaning one in `bot_authors` in `.claude/skills/steward/SKILL.md`, Claude Code's PR Steward starts by itself only once a check fails or times out on the latest commit. That has to happen within 24 hours after the pull request is opened, reopened, marked ready for review, or pushed to.

The repository's **Steward** option must be **On** or **On (including drafts)**. Some pull requests are still skipped, for example those from `github-actions[bot]`, those with auto-merge on, drafts under plain **On**, and those already open when you enabled the bot.